**Where the Anthropic Java SDK gets its OpenTelemetry settings**

A Java client for the Claude API can take its OpenTelemetry configuration from environment variables, from JVM system properties, or from options built in code.

Environment variables have a condition attached: a client reads them only if it was built with `fromEnv()`. A builder chain that omits this call leaves them unread, whatever the shell exports.

System properties rank above the environment. Three of them concern tracing: `anthropic.openTelemetry`, `anthropic.openTelemetryTracesContentMode` and `anthropic.openTelemetryTracesMaxContentBytes`. When a property and an environment variable disagree, the property wins.

Options in code are expressed as an `OpenTelemetryOptions` object passed to the client builder's `.openTelemetry(...)` method. To change one setting and preserve what `fromEnv()` read, begin with `OpenTelemetryOptions.fromEnv()`, call `toBuilder()` on the result, and edit that copy:

```java
import com.anthropic.core.opentelemetry.OpenTelemetryOptions;

var envOptions = OpenTelemetryOptions.fromEnv();
var client = AnthropicOkHttpClient.builder()
    .fromEnv()
    .openTelemetry(envOptions.toBuilder()
        .tracerProvider(tracerProvider)
        .build())
    .build();
```

Here `tracerProvider` is an OpenTelemetry tracer provider, the span-producing object that the application built earlier.

The package layout is worth memorizing, because the imports come from two places. `OpenTelemetryOptions`, `OpenTelemetryContentMode` and `OpenTelemetryRequestOptions` all live in `com.anthropic.core.opentelemetry`. The general `RequestOptions` class, which carries the settings of a single call, sits one level up in `com.anthropic.core`.